A network engineer at an online retailer wants agent sandboxes on Google Kubernetes Engine to reach outside services by hostname. He assumes that controlling traffic by name will also restrict which names a sandbox can look up and will carve out internal address ranges.

The `cma-sandboxes` Helm chart, which installs Claude Managed Agents self-hosted sandboxes on Kubernetes, offers the setting `egress.mode: fqdnGke`. On GKE, the optional hostname egress mode needs Dataplane V2. The `fqdnGke` mode has two known gaps that contradict his assumptions. First, it does not filter DNS lookups. Second, it has no list of excluded internal ranges. Before he puts `egress.mode: fqdnGke` in the chart's settings file, he should decide whether both gaps are acceptable, and he should not count on this mode for lookup filtering or for an internal-range exclusion list.